**The `/contact_center/analytics/dataset/historical/` path prefix**

`/contact_center/analytics/dataset/historical/` is the shared prefix of the historical dataset endpoints in the Reports V2 (CX Analytics) tag of the Zoom Contact Center API. The partner-built Zoom plugin in anthropics/knowledge-work-plugins lists eight of them, each called with GET and each ending in a dataset name:

```
GET /contact_center/analytics/dataset/historical/agent_performance
GET /contact_center/analytics/dataset/historical/agent_timecard
GET /contact_center/analytics/dataset/historical/disposition
GET /contact_center/analytics/dataset/historical/engagement
GET /contact_center/analytics/dataset/historical/expert_assist
GET /contact_center/analytics/dataset/historical/flow_performance
GET /contact_center/analytics/dataset/historical/outbound_dialer_performance
GET /contact_center/analytics/dataset/historical/queue_performance
```